Why would a stalled MCP call take over five minutes to fail on a self-hosted worker built with the Python SDK for the Claude Managed Agents beta? The MCP client talking to the wrapped MCP server has no timeout, so nothing ends the call early. The error tool result appears after 325 seconds, and the mechanism responsible is the worker's tool call limit. Setting a timeout on the MCP client avoids relying on it.